Customer-managed encryption keys (CMEK) with AWS KMS call for different preparation in the two Claude products. A Claude Platform organization needs a workspace that retains data. A new workspace is the best choice, since data that already exists stays under Anthropic's key. A Claude Enterprise organization should learn, before it begins, which features turn off or change once CMEK is in use.